**Q: `json` versus `pretty` in `ant --format`: which should feed a program, and which is for showing a teammate?**

Feed programs with `json`, and keep `pretty` for people. In the Claude API's `ant` CLI, `pretty` draws a box around the response to make it readable, and the result isn't JSON, so a JSON parser can't use it. Indented JSON, which many tools call "pretty-printed", comes from `json` or `auto`.

```bash
ant models retrieve --model-id claude-opus-5-6 --format pretty   # boxed, for reading
ant models retrieve --model-id claude-opus-5-6 --format json     # indented JSON
```

Those are three of seven accepted values. The complete set for `--format` is `auto`, `json`, `jsonl`, `yaml`, `pretty`, `raw` and `explore`.